**`timeout_seconds` in a wait call**

`timeout_seconds` is an optional input of the wait tool, which Claude uses to wait for results from async tools on the Claude API (on models that support them). Claude sets it to limit that single wait, and the API doesn't act on it. The call arrives like a call to any tool your application runs, in a response whose `stop_reason` is `tool_use`:

```json
{ "type": "tool_use", "id": "toolu_02", "name": "wait", "input": { "timeout_seconds": 120 } }
```